**`content_block_delta` and `content_block_stop` for streamed tool use**

In a streamed Claude API response, `content_block_delta` events carry tool use content blocks as partial JSON strings. Each string is only a fragment, so the client accumulates the pieces as they arrive. The `content_block_stop` event marks the point at which the collected text can be parsed as complete JSON, and that parsing can be done with Pydantic or with the SDK helpers. A reference answer in the evaluation of the Claude Cookbook RAG (Retrieval Augmented Generation) guide, published July 2, 2024, described this process.